An email-marketing product is halfway through an A/B test comparing subject lines written at different randomness levels. Upgrading to the `anthropic` Python SDK 1.x makes the `temperature=` argument raise `TypeError`, and removing it would end the experiment.

The route for keeping it is `extra_body`, a dict that the SDK merges into the request JSON as-is:

```python
# Before (0.x)
client.messages.create(..., model="claude-sonnet-4-6", temperature=0.2)

# After (1.x)
client.messages.create(..., model="claude-sonnet-4-6", extra_body={"temperature": 0.2})
```

Three conditions must all hold. The code still sends API version `2023-06-01`, since `2026-10-21` rejects `temperature`, `top_p` and `top_k` on every model. The pinned model accepts the parameter, as Sonnet 4.6 does. Finally, the code visibly depends on it, through something like this A/B test or a documented determinism requirement. The product's other calls, which have no such dependence, simply lose the argument.